**Our `CMA_SANDBOX_MAX_IDLE` is five minutes. What's the safe sequence for changing `files.store`?**

*Self-hosted Claude Managed Agents on Docker Compose. Done this once already, need it again.*

The sequence applies to every `files.store` change, not just the first. Stop your clients. From a separate terminal, verify that no session is `running`. Next, wait 1 minute longer than `CMA_SANDBOX_MAX_IDLE`, so six minutes for you, which lets idle sandboxes save their memory store files. A stack without that variable waits 2 minutes. Only then, in your Compose terminal, run:

```bash
docker compose stop sandbox
docker compose up -d --force-recreate cma-server sandbox
```

Check the server's file store test and the sandbox log before starting clients again.